Step 2 of the month-end-prep skill in Anthropic's Small Business plugin, when run on a Xero ledger, reports the count and amount of unreconciled bank lines, as in this example:

```
Unreconciled bank lines:   14 lines, AUD 6,240 across 2 accounts
```

It lists those lines so the owner can reconcile them in Xero before the close advances, and the "Needs attention" row of the Step 6 summary carries the count. Claude is told not to present such a line as an error: it is work not yet done, and the owner may have a reason, such as a payout not yet split or a supplier bill not yet entered.